**Q: Could a plugin evade Claude Code's sec-default mod by splitting a forbidden command across several sends to a held process?**

sec-default checks for that. A held child (`$.process.open`) is heard as `process.spawn` at its open and at each send. Each send is judged alone and joined to what the child was sent before: the newest 65,536 characters, less any refused send. The config folder's variable in one send and a settings file's name in another are therefore refused as one text would be. Once a third send in that span was cut short, failed or raised beside another, or where the open was not heard or has ended, every send from the `user` tier (plugins a person installs) is refused until the child is closed.